**An empty approval set blocks every refund (Python)**

Until your approval system adds an ID to the store, a refund request from Claude pays nothing, whatever text has appeared in the conversation. This Python example for Claude Platform async tools takes the `failed` path, since the set is empty:

```python
# Filled only by your approval system.
approved_refunds: set[str] = set()


def issue_refund(refund_id: str) -> dict[str, str]:
    if refund_id not in approved_refunds:
        return {
            "status": "failed",
            "content": f"Refund {refund_id} has no approval on record. Nothing was paid.",
        }
    # Your payment code goes here.
    return {"status": "completed", "content": f"Refund {refund_id} is paid."}


outcome = issue_refund("refund_2abc3def")
print(f"{outcome['status']}: {outcome['content']}")
```

In a running agent, your loop copies `status` and `content` from `issue_refund` into the `tool_result` block for that call.